**Paused with nothing finished yet**

A turn can pause before any block completes, leaving `content` empty. In that case no assistant entry is added, and the request goes out again with `messages` unchanged plus the resumption token. Once blocks do complete, they are placed in an `assistant` message at the end of `messages`, and all further pauses in the turn add their blocks to that same message, each time with the latest token. This one-message rule governs resuming requests in Resumable Messages, a Claude API feature in beta.